Does read-only access to files on Claude Models on Google Cloud (Anthropic managed) stop at metadata? It does not. A single IAM permission authorizes `GET /v1/files/{file_id}` as well as the download route `GET /v1/files/{file_id}/content`, so even `roles/claude.viewer` can retrieve a file's content. That permission is `files.get`. The viewer, user and admin roles all hold it, together with the one behind `GET /v1/files`, which is `files.list`.